Viktor's runners give sessions many tool servers, and he wants a single fleet-wide decision about how Claude Code searches among their tools. His workaround idea was asking each developer to configure it per session.

There's a simpler place. In Claude Code self-hosted environments (public beta on Team and Enterprise plans), the runner is the process you deploy to execute cloud sessions, and sessions inherit its environment. The variable `ENABLE_TOOL_SEARCH` controls MCP tool search. Setting it in the runner's environment applies it to every session that runner spawns.

Viktor adds `ENABLE_TOOL_SEARCH` where he sets the runner's other environment variables, such as the container spec or service unit. The setting covers only that runner's sessions. Since sessions are routed to an environment rather than to a specific runner, he sets the same value on each runner in the environment.